**Seeing what subagents write and think in Claude Code's stream-json output**

A program that reads Claude Code's stream-json output may want more than the main session's messages: it may also need what delegated subagents wrote and thought. Version 2.1.211 of Claude Code (July 15, 2026) introduced two ways to put subagent text and thinking into that stream. One was an environment variable named `CLAUDE_CODE_FORWARD_SUBAGENT_TEXT`, and the other was a command-line flag named `--forward-subagent-text`.